Seven answers are owed for every history edit that destroys earlier reasoning on a Claude API model with preserved thinking, Claude Opus 5.5 for example: its pattern, its place in the code, the traffic class it touches, whether it is intentional, how many conversations it hits, the turn where they first break, and the turns of reasoning forfeited. They map to `Pattern | Site (file:line) | Traffic class | Deliberate? | Conversations affected | First-break turn | Reasoning lost (turns)`. A preserved-thinking migration report puts them in its "Causes found" table, captioned "ranked by reasoning lost".